**Q: Wasn't `claude-opus-5` one of the models that came with the big 0.2.0 release of ClaudeForFoundationModels? I'm writing up our upgrade history and want the date right.**

It came earlier than that. ClaudeForFoundationModels (the anthropics/ClaudeForFoundationModels repository) added `claude-opus-5` in version 0.1.4, released on 2026-07-24, and that addition was the one feature listed for the release.

The models added in 0.2.0, released on 2026-09-09, were `claude-fable-5` and `claude-fable-5-1`. For the rest of your Opus timeline, `claude-opus-5-5` was added in 0.2.1 on 2026-09-22, and Opus 5.6 was added in 0.2.4 on 2026-12-21. The entry you need for `claude-opus-5` is version 0.1.4, dated 2026-07-24.